# Worked Example: One Morning of a Daily Scheduled Task

A user of Claude Desktop on third-party (3P), version 20.24353.0, has saved a prompt as a scheduled task in the Claude tab that runs daily at 8:00 AM on a laptop.

**No network.** The laptop is awake but offline at start time, so the run waits for a connection.

**A 503.** The connection returns, and the gateway answers 503 before Claude starts to respond. Claude Desktop notifies the user of this first failure and starts the run again. It can do so up to eight times over three to four hours, stopping at the next scheduled time, and will report the final outcome. No answer at all, a 500, or a 529 would be handled alike. A 401, a 403, or a failure after Claude began responding would get no retry.

**Variations.** Had the gateway returned 429, this version would retry up to three times, unless the error named a longer-lasting cause such as a spend limit or daily quota. Earlier versions don't retry 429. Had the task's model been overloaded, the run would first try other models on the deployment's list, a behavior of version 20.10192.0 or later.

**An approval prompt.** A later attempt gets through, and Claude reaches a step that needs approval. The run waits and the user is notified, but the user is away. Two hours pass, and Claude Desktop declines the prompt. A second prompt in the same run is declined immediately. The run proceeds without both steps and reports **Scheduled task skipped a step**.

On a more frequent schedule the wait would have a further cost, because a pending Claude tab prompt delays the task's next scheduled run.